**Fullscreen-only theme tokens in Claude Code**

`userMessageBackgroundHover`, `selectionBg` and `composerSidebarBackground` take effect only in Claude Code's fullscreen rendering mode. `userMessageBackgroundHover` is the background behind a message while it is hovered or expanded. `selectionBg` is the background of text selected with the mouse. `composerSidebarBackground` is the background of the panel beside the conversation, such as the diff panel or a mod's pane. They go under `overrides` in a custom theme file in `~/.claude/themes/`:

```json
{
  "base": "dark",
  "overrides": {
    "userMessageBackgroundHover": "#312e81",
    "selectionBg": "#334155",
    "composerSidebarBackground": "#0f172a"
  }
}
```